**Q: So if a plugin's GitHub repo gets transferred to another owner, owner-liveness-sweep flags it as `repo_missing`, correct?**

No, a transfer produces `repo_moved`. In the `owner-liveness-sweep` action of anthropics/claude-plugins-community, `repo_moved` covers a repository whose canonical `nameWithOwner` no longer matches the owner listed in the marketplace, which is what a rename or transfer redirect looks like. The listed URL should then be reviewed or refreshed.

`repo_missing` is a separate class, reserved for a repository that no longer resolves at all because it was deleted or made private. Both classes carry the severity "Reported", which means they appear in the findings without failing the run.